Once a user has typed the name that a running MCP (Model Context Protocol) task asked for, the client has to send it back to the server. In the example flow of SEP-2663 (Tasks Extension, created 2026-04-27, Final; later protocol changes are not reflected), the answer is placed in `params` beside the `taskId`:

```json
"inputResponses": {
  "name": {
    "action": "accept",
    "content": { "input": "Luca" }
  }
}
```

The key `"name"` matches the key under which the question appeared in `inputRequests`. The JSON-RPC method that carries these parameters is `tasks/update`.